**Leaving the fetch cap unset on a helper agent**

Agent A runs a Claude Managed Agents (beta) multiagent session and calls agent B, which in turn calls agent C. If C's tool configuration says nothing about how much fetched content may enter the context, C borrows B's limit. When B is silent too, A's current configuration applies. Had C set a limit itself, neither B nor A would override it. The setting in this example is `max_content_tokens` on `web_fetch`, and `user_location`, which localizes `web_search` results, is inherited along the same path.